A data team manager at a grocery retailer has just launched an analysis job that a colleague wrote. It has been running for a couple of minutes, and he wants to see which commands the assistant is running and how many tokens it is using, without adding print statements to the script.

For Claude Managed Agents, Anthropic's hosted agent runtime, the Console covers this. A session is one running agent instance, and opening it in the Console under Sessions shows every event, tool call and token count live. A session's trace is at `https://platform.claude.com/sessions/{session_id}`, so the Python script only needs to print the link after creating the session:

```python
print(f"Trace: https://platform.claude.com/sessions/{session.id}")
```

The same link is useful in an error message. Code that reads the event stream and sees `session.status_terminated` can include the trace address in the exception it raises.